A journaling app loads saved chat turns from its database and converts each row with a small Python helper that takes the speaker as an argument. After the move to the Anthropic Python SDK v2, the type checker rejects the helper's return line, though the code still runs.

`MessageParam` in v2 is a union with a separate type for each role. When `role` comes from a variable that could hold several roles, the dict matches none of those types. Only type checking is affected. Building the dict for one role per branch resolves it:

```python
# Before
def to_message(role: Literal["user", "assistant"], text: str) -> MessageParam:
    return {"role": role, "content": text}


# After
def to_message(role: Literal["user", "assistant"], text: str) -> MessageParam:
    if role == "user":
        return {"role": "user", "content": text}
    return {"role": "assistant", "content": text}
```